# Decision Guide: Choosing Audio Parameters in `@zoom/rtms`

The `@zoom/rtms` SDK, which receives Zoom RTMS media, describes audio with numeric parameters passed to `client.setAudioParams({...})`. That call comes before `client.join(payload)`. The options here are those listed in the SDK Quickstart of the Zoom plugin's RTMS skill.

**1. Do you need stereo?** If so, set `channel` to 2 and use OPUS, because stereo works only with that codec. For mono, set `channel` to 1.

**2. Which codec?** The `codec` values are 1 for L16 (PCM), 2 for G.711, 3 for G.722 and 4 for OPUS. OPUS is the default. Picking any of the first three rules out stereo.

**3. RTP or raw audio?** A `contentType` of 1 selects RTP, and 2 selects RAW_AUDIO.

**4. Which sample rate?** The `sampleRate` parameter takes a code, not a frequency: 0 means 8kHz, 1 means 16kHz, 2 means 32kHz and 3 means 48kHz.

**5. One stream or one per person?** Set `dataOpt` to 1 for a mixed stream, or to 2 for multi-streams with one stream for each participant.

**6. How large should chunks be?** `duration` is the chunk size in milliseconds. It must be a multiple of 20 and cannot exceed 1000.

The quickstart's own example answers these questions as follows, and adds `frameSize`, the number of samples per frame:

```javascript
client.setAudioParams({
  contentType: 2,    // RAW_AUDIO
  codec: 4,          // OPUS (default)
  sampleRate: 3,     // 48kHz
  channel: 2,        // Stereo (only with OPUS)
  dataOpt: 2,        // AUDIO_MULTI_STREAMS (per-participant)
  duration: 20,      // 20ms chunks
  frameSize: 960     // Samples per frame
});

client.join(payload);
```